**Finding the full code for the cookbook's three agents**

Developers looking for ideas on integrating a `claude_agent_sdk` (Python) agent into a production system can read complete working versions of every agent in the Claude Cookbook's agent SDK tutorial series. As of September 12, 2025 there were three, each kept in a directory of its own and provided as inspiration. The research agent's code is under `research_agent/`, the Chief of Staff multi-agent framework is under `chief_of_staff_agent/`, and the GitHub monitoring agent is under `observability_agent/`.